Scanning the artifact list in her Claude data export, a novelist notices gaps. A character chart that Claude made in a chat in spring 2026 is missing, and so is a plot timeline she deleted last week.

Two kinds of artifact are left off that list. Deleted artifacts are excluded, which explains the timeline. Legacy artifacts are excluded as well; these are the ones made in a chat before September 16, 2026, and her spring chart falls in that group.

For the chart there is another place to look. A legacy artifact's text is usually in the chat where it was made, so she should search that conversation. Listing artifacts as links is a change that is still rolling out, and an export it hasn't reached may still include artifacts' contents.